A team that sees no `anthropic_access` events in its Compliance API Activity Feed may wonder whether human-access recording is active for the organization at all. The way to find out is to contact the Anthropic account representative. If the answer is no and the team wants the record, the representative is also the person who takes the request. The feature to ask about by name is Access Transparency, which is available to eligible customers.